**What protects saved Claude for Government conversations on disk**

Seeing that connector OAuth tokens are stored with operating system encryption (macOS Keychain on a Mac, DPAPI on Windows), a reviewer might assume saved chats get the same treatment. They don't. In Claude for Government, Claude Desktop leaves local conversation files unencrypted at the application level, and a crash may write a crash dump, also unencrypted, into the app's local data folder with conversation text or a credential inside. The control that encrypts conversation content at rest is full-disk encryption on the workstation, with LUKS, FileVault, and BitLocker as examples.